An auction house is planning four agents: one routes bidder emails, one answers catalog questions, one maintains the bidding site's code, and one traces tangled ownership histories. The developer wants each to consult a guiding model and must first choose the working models.

The advisor tool (Messages API, beta) supplies the consultation, and the accepted advisors depend on the working model, called the executor. Anthropic describes current executors this way:

- Claude Haiku 5.5: for high-volume, latency-sensitive tasks such as classification, extraction and routing, which matches the emails.
- Claude Sonnet 5.6: the best combination of speed and intelligence, a candidate for catalog questions.
- Claude Opus 5.6: for long-running agentic coding and knowledge work, like the site code.
- Claude Fable 5.2 and Mythos 5.2: for demanding reasoning and long-horizon agentic work, like the histories.

All of these accept `claude-fable-5-2` or `claude-mythos-5-2` as advisor.